The `triage-nda` skill, from the Legal plugin in Anthropic's knowledge-work-plugins repository, sets its standard position as resisting residuals clauses in non-disclosure agreements. It warns that a clause drawn too broadly effectively grants a license to use the disclosing party's confidential information for any purpose. If such a clause is required, the skill applies three limits. The clause covers only general ideas, concepts, know-how or techniques retained in the unaided memory of individuals who had authorized access. It explicitly excludes trade secrets and patentable information. It grants no IP (intellectual property) license.